Treat an Access Transparency event as committed to the beta transparency log only after its inclusion has been verified; proofs come from `GET /v1/compliance/transparency_log/inclusion`. Escalate if the event has a log position yet the proof remains unavailable well past the time when a signed checkpoint covering it should have appeared. The position alone tells you where to look and proves nothing. On the Activity Feed, that pointer is `transparency_log_leaf_index`.